**Opus in Claude Code**

Opus is the recommended starting point for most coding in Claude Code, including features, debugging, refactors, and architecture calls. As a rough guide, it offers deeper reasoning for harder problems such as large cross-cutting refactors, difficult debugging, and architectural decisions. The trade-off is that Opus uses meaningfully more of your quota, so consider switching to Sonnet for routine work. Exact Opus versions and availability change over time, and `/model` shows what your account has.